**Q: I've used a fair number of Claude plugins, and I like to know what each piece is for. In MegaScenes' Image Generator there's an item called `shape-composition-megascenes`. When does it apply, and what do I get back?**

It applies when a person wants a modular geometric pattern tile. Its description reads: "Use when the person wants a modular geometric pattern tile: assemble explicit shapes, repetitions, layout and palette with MegaScenes and give them its file link." So it tells Claude to do two things. First, Claude builds the tile with MegaScenes from explicitly specified shapes, repetitions, layout and palette. Second, Claude hands over the result as the tile's file link. If you ask for a geometric tile in a chosen palette, that link is what the instruction says you should receive.